Success in a `runc` (standard container runtime) rollout of self-hosted Claude Managed Agents on Kubernetes can be read from two objects. On the RuntimeClass named `runc`, the handler is `runc`. On the sandbox pod of a running session, found in namespace `cma` by the label `anthropic.com/role=sandbox`, the runtime class is `runc` and the node is one that you reserved for sandboxes. The pod's node comes from `.spec.nodeName`, while its runtime class comes from `.spec.runtimeClassName`.